Rafael runs developer tooling at a retailer whose Claude Code cloud sessions execute on company hosts. Those sessions call services that need credentials, and he has begun sketching a small relay of his own that would attach tokens to outgoing requests.

Claude Code already has a component for that job, the self-hosted Agent Proxy. It is a proxy you run in your network that adds saved credentials to sessions' requests. It is a recommended addition to the three required parts of a self-hosted environment (environment, runner, session): use one by default, unless its limits rule it out.

Three conditions matter before Rafael adopts it. The self-hosted Agent Proxy is in public beta, it needs Claude Tag, and it sends request details to Anthropic. Self-hosted environments themselves are in public beta for Team and Enterprise organizations and are off by default.